Kenji builds software for a real-estate agency. Buyers can already join virtual tours from the agency's site, but now agents want to start those Zoom meetings themselves from the same page. He asks what extra credential a starting host needs. The Zoom plugin in Anthropic's knowledge-work-plugins repository lists it in its Meeting SDK reference as `ZOOM_ZAK`, the host authorization token for start flows.

This value is required in host flows only, so the buyers' join flow does not call for it. It is also obtained differently from the SDK key and secret, which are copied from App Credentials in Zoom Marketplace. `ZOOM_ZAK` is generated through the Zoom REST API user token endpoint, so Kenji adds a call to that endpoint for the agents' start flow.